**Getting a parseable verdict from a judge model**

Computing precision, recall and F1 in code requires a judge's verdict in a fixed shape: a true or false mark for each expected item, plus a list of extra items. The judge also needs the question, the typed correct answer and the response, each in its own XML tag (`<question>`, `<correct_answer>`, `<response>`), and is told that exact wording isn't required. The F1 grader prompt in the Claude Cookbook's agentic search harness does all this and requires the reply below, with a one-sentence explanation and one `<item>` per expected answer:

```xml
<evaluation>
<explanation>one sentence</explanation>
<correctness_details>
<item answer="expected_item_1" correct="true|false"/>
</correctness_details>
<excessive_answers>
<item>extra_item_if_any</item>
</excessive_answers>
</evaluation>
```